The Claude API settings that turn thinking off, or turn off only up-front thinking, may not combine with per-message effort. Per-message effort is the form of the effort control that changes the level between user turns of a conversation while keeping the cached prompt prefix. An application that already relies on it to raise effort for hard turns should confirm compatibility before adding either thinking setting to cut latency.